**Four mistaken assumptions about fallback on Claude Platform**

Fallback is the practice of letting another model take over a request that Claude refused. The assumptions below sound reasonable, and each one skips a condition.

**"Every refusal gives me fallback credit."** Fallback credit rests on a credit token, and a refusal has that token in certain cases only. Even with a token in hand, the retry has to match certain conditions in order to redeem the credit. An application should test for the token rather than presume it.

**"Redemption is described once and applies everywhere."** Claude Platform documents the handling of fallback credit redemption by mode and by platform. A developer who has confirmed the behavior for one combination should look it up again before deploying on another platform or using another mode.

**"I use fast mode, so I already know the speed of the fallback attempt."** The speed of a fallback attempt is determined by rules that cover fallback together with fast mode. What to set is spelled out for each way of falling back, which makes the chosen fallback mechanism part of the question.

**"The client-side middleware is identical in all SDKs."** Client-side fallback ships as SDK middleware, but that middleware varies with the programming language. Each SDK has names and options for it. An identifier remembered from one language should be verified in the client-side fallback reference before it is used in another.